Which Claude models can return as many as 300k output tokens in a batch? Five are Opus models (Claude Opus 4.6, 4.7, 4.8, 5 and 5.5), three are Sonnet models (Claude Sonnet 4.6, 5 and 5.5), and one is Claude Haiku 5.5. The higher limit is a beta feature of the Message Batches API, so a batch aimed at one of these models opts in by sending the beta header below.

```
output-300k-2026-03-24
```